**Anthropic's Python sample sets `COMPACT_AT_TOKENS = 2000`. Is that the recommended production value?**

No. That number is deliberately low so a short demo conversation triggers on-demand compaction, the Claude API beta (header `compact-2026-09-04`) for summarizing a conversation when your code chooses. Set yours near your real input budget, below the model's context window. The trigger itself carries over:

```python
conversation_tokens = response.usage.input_tokens + response.usage.output_tokens
if conversation_tokens > COMPACT_AT_TOKENS and turn < len(QUESTIONS):
    ...  # send the compaction request
```

`response` is the latest reply, and `turn < len(QUESTIONS)` confirms another turn remains. Output tokens count because the next request resends the reply. With prompt caching, add `cache_read_input_tokens` and `cache_creation_input_tokens` as well.